A cloud administrator at a furniture manufacturer wants to script the rollout of six workload identity federation rules to a new workspace. Before writing the loop, he asks which of the six his script can handle and which he might have to do another way.

The deciding property is each rule's `oauth_scope` value. The Claude API's Add Federation Rule Workspace endpoint (`POST /v1/organizations/federation_rules/{federation_rule_id}/workspaces`, beta organization API) is called with an OAuth access token that has the `org:admin` scope. With such a token he can manage rules whose `oauth_scope` is `workspace:developer` or `workspace:inference`. Rules with any other scope may need a Console session instead. He can therefore sort the six by `oauth_scope`, script those in the two supported groups, and be ready to handle the remainder from a Console session.